The anchor controls in the Binder Gauntlet back-test against PD-L1 separated clearly on "all three", the mean ipSAE interface confidence of the screen's three programs. Natural PD-1 ectodomain (PDB 4ZQK, chain B) scored 0.83 and engineered high-affinity PD-1 (PDB 5IUS, chain A) scored 0.84. The negative anchors sat near zero: shuffled natural PD-1 at 0.00 and barstar (PDB 1BRS, chain D) at 0.03. These values reproduced the rubric's Part 3 table, measured the day before, to within 0.02 in every entry.